**"Additional" means it only adds things, right? So `putAdditionalHeader()` can't clobber anything, and any input is harmless?**

The name is misleading on that point. In the Anthropic Java SDK, a value that you pass to a `putAdditional` method can replace a value that the client sets, and a header is one example. There is a second effect: if you already set the same name on the builder, the SDK can send both values.

For security reasons, use these methods only with trusted input data. The warning covers `putAdditionalHeader()`, `putAdditionalQueryParam()`, and `putAdditionalBodyProperty()` on a params builder such as the one for `MessageCreateParams`, and also `putAdditionalProperty()` on a nested builder such as the one for `Metadata`.